**Can my nightly agent get a GitHub repo if the environment is self-hosted?**

*I've used Claude Managed Agents for a while and assumed every resource type works everywhere. The plan is a scheduled deployment on our self-hosted environment with a repository, one input file and a memory store attached.*

Only one of those three will work there. For a scheduled deployment (beta, header `managed-agents-2026-04-01`) that targets a self-hosted environment, `memory_store` resources can be attached, provided you run an SDK worker. The `github_repository` and `file` resource types need a cloud environment. To attach the repository and the file as resources, point the deployment at a cloud environment. Staying self-hosted leaves you the memory store, which you attach through the API or SDK.